**We never listed the code execution tool in our request. We only added web fetch to an app that already has a local shell tool, so the "two environments" warning doesn't apply to us, right?**

It does apply. On the Claude API, web fetch and web search enable code execution automatically. Your client-side shell was the first execution environment, and Anthropic's sandboxed container is now a second one that Claude has to tell apart from it.

System prompt instructions are especially important in this combination. State that variables, files and state don't persist between the environments, that the sandbox is for general-purpose computation while your shell is for the user's local system, files or data, and that outputs must be included explicitly in later tool calls.